**Recipe for request number two?** *Claude Messages API, raw JSON, tool already executed.*

Three steps. Start from the complete first request, unchanged. Append an `assistant` message whose `content` is the first response's `content` array. Then append a `user` message holding a `tool_result` block. With a `get_weather` tool on `claude-opus-5-6`, these two entries go after the original question in `messages`:

```json
{
  "role": "assistant",
  "content": [
    { "type": "thinking", "thinking": "", "signature": "EosnCkYICxIMMb3L" },
    {
      "type": "tool_use",
      "id": "toolu_01T1x1fJ34qAmk2tNTrN7Up6",
      "name": "get_weather",
      "input": { "city": "San Francisco" }
    }
  ]
},
{
  "role": "user",
  "content": [
    {
      "type": "tool_result",
      "tool_use_id": "toolu_01T1x1fJ34qAmk2tNTrN7Up6",
      "content": "Morning fog, then sun. High of 64°F, wind 15 mph."
    }
  ]
}
```

The assistant entry keeps every block from the response, including the `thinking` block with empty text, which is required during tool use.